**Specification: a one-time backfill of restricted and banned user profiles**

**Purpose.** Record every Claude API user profile that currently has an open enforcement action, meaning a restriction or ban that Anthropic applied.

**Why events can't supply this.** Organization webhooks (beta) define the event `user_profile.enforcement_action_opened`, whose delivery isn't live, so Anthropic doesn't send it. Delivery also isn't retroactive: an action that opened before the endpoint was registered, or before Anthropic turned on event delivery for the organization, gets no opened event. Such an action still shows on the profile, and the backfill reads it from there.

**Requirements.**

1. The job lists user profiles with both filters, `enforcement_status[]=restricted` and `enforcement_status[]=banned`.
2. Its `anthropic-beta` header must not have `user-profiles-2026-09-04` or any earlier user profiles beta. With one of those present, the `enforcement_status[]` filter fails with a `400`, and responses leave out `enforcement_status` and `enforcement_actions`.
3. The job requests further pages until a response has `next_page` equal to `null`.
4. The number of profiles on a page is never used to detect the end. A response might hold fewer profiles than `limit`, or zero, while more remain.

**Acceptance case.** Suppose three responses arrive:

| Response | Profiles | `next_page` | Job behavior |
| --- | --- | --- | --- |
| 1 | fewer than `limit` | not `null` | continue |
| 2 | none | not `null` | continue |
| 3 | some | `null` | store them and stop |

A job that quits after response 1 or 2 fails acceptance, because it misses the profiles in response 3.